The IAM permission `sessions.get` on Claude Models on Google Cloud (Anthropic managed) reaches well beyond `GET /v1/sessions/{session_id}`. It also authorizes the session's event history (`GET /v1/sessions/{session_id}/events`), its event stream (`GET /v1/sessions/{session_id}/events/stream`), its resources and its threads, including each thread's `/events` and `/stream` routes. All three predefined roles hold it. That includes `roles/claude.viewer`, so anyone granted the Viewer role can read the full event history of every session.